**Q: So I put my remote MCP server's URL into `claude_desktop_config.json` and Claude Desktop acts like it isn't there. That's the right file for this, isn't it?**

It is the wrong place for a remote server. The `build-mcp-server` skill in Anthropic's `mcp-server-dev` plugin warns that remote servers configured in `claude_desktop_config.json` are ignored, which matches what you are seeing. In Claude Desktop, and likewise in Claude.ai, a remote streamable-HTTP MCP server is added through Settings → Connectors → Add custom connector, using the URL of the deployed server. Claude Code has its own route, the command `claude mcp add --transport http <name> <url>`. In both cases the user adds the URL directly and there is no install step.